**I keep pasting the same instructions and helper scripts into Claude prompts. Is there a packaged way to do this?** *Someone on my team said "Skills," but I don't know what that means on the Claude API.*

They meant Agent Skills. A Skill is an organized folder that holds instructions, scripts, and resources, and it extends what Claude is capable of. That folder format is the packaging you're describing.

The Claude API gives you two routes. One is to use pre-built Skills, which Anthropic builds and maintains. The other is to create custom Skills of your own, manage them through the API, and use them in your requests. Instructions and scripts specific to your team would go into a custom Skill.